**Parsing file results that differ in shape**

A script review tool renders Claude's file activity, but its parser crashes on some results because it expects every one to contain file text.

In the Claude API's code execution tool, file operations return a `text_editor_code_execution_tool_result` block, and the shape of its `content` follows the command Claude issued. The parser should branch on the `type` inside `content`:

| Command | Content type | Fields |
| --- | --- | --- |
| `view` | `text_editor_code_execution_view_result` | `file_type`, `content`, `num_lines`, `start_line`, `total_lines` |
| `create` | `text_editor_code_execution_create_result` | `is_file_update` |
| `str_replace` | `text_editor_code_execution_str_replace_result` | `old_start`, `old_lines`, `new_start`, `new_lines`, `lines` |

File text arrives in the `content` field of a view result. For a create, `is_file_update` tells whether the file already existed. An edit's `lines` field is in diff format, which suits a review screen:

```json
"lines": ["-  \"debug\": true", "+  \"debug\": false"]
```